A wedding toast generator has a launch checklist with two lines: "model runs in the US" and "data kept in the US." Its developer added one request parameter and ticked both lines.

That parameter settles only the first line. Claude Platform's data residency feature answers the two questions with two independent settings. Inference geo decides where model inference runs for each request, through the `inference_geo` parameter (Claude 4.6 and later models) or a workspace default. Workspace geo decides where data is stored at rest and where endpoint processing, such as image transcoding and code execution, takes place.

Sending `inference_geo: "us"` therefore covers inference and nothing else. For the second line, the developer looks at the workspace geo in the Claude Console. It is set when the workspace is created, cannot be changed afterward, and currently has `"us"` as its only available value.